Theo wants a dashboard pane in Claude Code showing the current permission mode, the MCP servers and which plugins are loaded. His draft parsed settings files to work this out, and it fell behind when he switched modes mid-session.

Claude Code 2.1.333 (November 30, 2026) published these values to mods, the plugin code that uses the `$` API. The release added read-only `$.state` values under `plugin: "engine"`. They cover the permission mode and rules, the MCP servers, terminal focus and the loaded plugins.

Theo's mod reads from `$.state` under `plugin: "engine"` and fills his pane from there. Terminal focus is available too if he wants the pane to react to it. The values are read-only, so his mod can display the permission mode this way but can't change it.